Annotations that change from one invocation to the next, known as runtime annotations, were an open question for the Model Context Protocol (MCP) as of 2026-04-20. So were tool response annotations and structural changes to the annotation system itself. Weighing whether any of these deserves a place in the protocol is part of the work that the charter of that date gives to the MCP Tool Annotations Interest Group.